**Questions and answers about the Theme Examples plugin**

**How does someone find out what the backdrops are called?**
Theme Examples, a plugin from the Claude marketplace, puts animated backdrops behind the chat in the Claude desktop app. Running this command names them:

```
/custom-theme list
```

**Does one backdrop apply everywhere?**
The plugin assigns backdrops one per project or one per session, so the unit that a backdrop belongs to is either a project or a session.

**Why did fireworks appear over the theme?**
Theme Examples sets off fireworks over the theme whenever Claude says "merged". If that word turns up in what Claude says, the display follows.

**Can the fireworks be started without waiting for that word?**
Yes. A user can launch them by hand with this command:

```
/fireworks
```

**Which marketplace category holds Theme Examples, and what ships with it?**
It is listed under Claude settings. The listing of what is included shows a hook, and the hook's name is `register.tsx`.

**What does the Verified label on Theme Examples mean?**
Verified is the developer tier that the marketplace shows for this plugin. A plugin with that tier comes from a developer whose identity has been verified by Anthropic, which is how the Claude plugin marketplace defines Verified plugins.